A QA engineer builds an agent that inspects a desktop point-of-sale app. She wants to turn some actions off entirely, review others before they happen, and add a caching field to the tool definition. Three constructor options cover these needs, and both the browser and computer toolset classes accept them. The classes are in beta in Anthropic's Python and TypeScript SDKs.

`configs` chooses which members, the individual tools in a toolset, are enabled. `confirm` takes a callable that approves or refuses every call. `tool_configs` (`toolConfigs` in TypeScript) adds fields such as `cache_control` to the toolset's entry in `tools`. With her own Python driver class `MyDesktop`, her `display`, and her `confirm` function, she writes:

```python
desktop = MyDesktop(display, confirm=confirm)
```

A computer driver implementing `type`, `key`, or `hold_key` must have `confirm` unless `configs` disables those tools.